**Q: I'm new to Zoom webhooks. What does the Zoom plugin's sample server for meeting events look like, and where does Zoom send the events?**

The partner-built Zoom plugin in the anthropics/knowledge-work-plugins repository includes a use case called "Meeting Details with Event Subscription". Its third step is a Node.js server built on Express. It parses request bodies with `express.json()`, uses Node's `crypto` module for hashing, and listens on port 3000. Zoom's meeting notifications arrive as POST requests to `/webhooks/zoom`, and the webhook secret is read from the `ZOOM_WEBHOOK_SECRET` environment variable.

```javascript
const express = require('express');
const crypto = require('crypto');

const app = express();
app.use(express.json());

app.post('/webhooks/zoom', async (req, res) => {
  const WEBHOOK_SECRET = process.env.ZOOM_WEBHOOK_SECRET;
  // ...
});

app.listen(3000, () => {
  console.log('Webhook server running on port 3000');
});
```